**`role: "system"` entries inside the summarized range**

A `role: "system"` entry in `messages`, called a mid-conversation system message, gets no special treatment when it falls among the turns that Claude API compaction summarizes (beta header `compact-2026-09-04`, models such as `claude-opus-5-6`). It is summarized along with everything around it. Its text instructions stop applying, and any per-message effort level it set stops applying as well. Tool changes are the part that can carry over, which requires the `inline-tools-2026-09-15` beta header.